**Claude Code and Cowork usage without a project ID**

Claude Code and Cowork usage on a person's own computer is sometimes reported with no project ID in Usage and Cost Analytics API reports by project and project tag (beta). This happens to some usage that is for a project the person can't open. The project might be deleted, it might be outside the organization, or it might be another person's private project.